A support operations lead wants every agent to keep the same ticket-triage tooling in Claude. She has been reminding people in a weekly message, yet some agents still switch it off and forget to switch it back on.

On Claude Team and Enterprise plans, an owner distributes plugins through an organization plugin marketplace, and each plugin has an installation preference. The preference she needs is "Required." A Required plugin appears in every member's list without any action and carries the label "This plugin is required by your organization." Members can't turn it off or remove it. It also stays on in Claude Code sessions that sync the member's account plugins, so an owner should review the plugin's hooks before choosing it. The gentler "Installed by default" setting also pre-installs the plugin, but members can turn it off.